**We're a Node shop and I'm new to Claude Managed Agents. What does it look like in TypeScript to build an agent that has some skills attached?**

With the TypeScript SDK, you pass one object to the beta method `client.beta.agents.create()`, and its `skills` array lists the skills, which are reusable bundles of domain expertise loaded on demand:

```ts
const agent = await client.beta.agents.create(
  {
    name: "Financial Agent",
    model: "claude-opus-5-6",
    system: "You are a financial analysis agent.",
    skills: [
      { type: "anthropic", skill_id: "xlsx" },
      { type: "custom", skill_id: "skill_abc123", version: "latest" },
    ],
  }
);
```

Note that the key is `skill_id` in snake case, even in TypeScript. Here `xlsx` is Anthropic's pre-built Excel skill, and `skill_abc123` stands for a custom skill's ID from the Skills API.